**The PostHog Plugin for Claude Code: An Overview**

PostHog is an analytics platform, and the PostHog plugin listed in the Claude plugin marketplace on claude.com connects Claude Code directly to a user's PostHog platform. Once the two are linked, a developer can reach PostHog analytics, feature flags, experiments, error tracking and insights from inside the AI coding tool.

The marketplace listing puts the plugin's reach at 27+ PostHog tools and describes five kinds of work that they cover:

1. Querying insights
2. Managing feature flags
3. Running A/B experiments
4. Tracking errors
5. Analyzing LLM (large language model) costs

All five are available through natural language, according to the listing. The user writes a question or an instruction in ordinary words, and Claude handles the API calls to PostHog. One of the listing's examples is the question "What are my top errors this week?", which asks for error tracking data without the user writing an API request.

Information can also travel the other way. Besides bringing PostHog data into Claude Code, the plugin can capture Claude Code sessions and send them to PostHog LLM Analytics. This capture is optional. A developer using the plugin therefore has two separate capabilities to think about: querying and managing PostHog from Claude Code, and recording Claude Code sessions in PostHog LLM Analytics.